Memory is a client tool on Claude Platform that lets Claude read and write memory across sessions. As a client tool, it has a schema that Anthropic publishes and builds into Claude, while execution happens where the developer's code runs. Four of the SDKs ship a helper that handles Claude's memory calls. The helper works against storage that the developer provides, so choosing and supplying that storage is part of the application's job.